A new hire at a travel startup has a tool server ready but no Anthropic API key yet, and he wonders whether he can at least confirm the server connects. With the Ruby client from the Model Context Protocol (MCP) tutorial "Build an MCP client" (docs version 2026-07-28), he can. The entry point reads the server script path from `ARGV[0]`; with no argument it prints a usage line and exits with status 1. It connects to the server first, which prints the tool names, and only afterwards checks `ANTHROPIC_API_KEY`. A nil or empty key ends the program with a prompt to set it.

```ruby
if ARGV.empty?
  puts "Usage: ruby client.rb <path_to_server_script>"
  exit 1
end

client = MCPClient.new
client.connect_to_server(ARGV[0])

api_key = ENV["ANTHROPIC_API_KEY"]
if api_key.nil? || api_key.empty?
  puts <<~MESSAGE
    No ANTHROPIC_API_KEY found. To query these tools with Claude, set your API key:
      export ANTHROPIC_API_KEY=your-api-key-here
  MESSAGE
  exit
end
```